To use one Developer API key across several workspaces, create a personal or service account key that is scoped to the organization. The requirement that comes with this reach is that each Claude API call must state which workspace it is for. The header that carries this is `anthropic-workspace-id`, shown here with a placeholder value:

```http
anthropic-workspace-id: YOUR_WORKSPACE_ID
```